A user of a personal assistant app turns off "watch my inbox" and expects the alerts to stop. The app's developer currently kills the entire server process to achieve that.

The MCP Events extension (SEP-3415, created 2026-10-05) defines cancellation for a single `events/stream` push subscription, and the method depends on the transport. On Streamable HTTP, the client aborts the request stream. That abort is the terminal signal, and no result is sent. On stdio, the client sends `notifications/cancelled` with the `requestId` of the `events/stream` request:

```json
{"jsonrpc":"2.0","method":"notifications/cancelled","params":{"requestId":1}}
```

Either way the server MUST stop delivering events and release the associated resources. A stdio server MAY follow up with `StreamEventsResult`, the empty final response. Leaving it out is the expected behavior, because the core protocol says servers SHOULD NOT respond to cancelled requests.